**Q: Alert deadlines aside, what else might we have to promise for EFS? Login rules? Architecture changes?**

Both. Before you accept the terms for Enterprise Frontier Safeguards (EFS, in beta), the Verification Portal can ask you to confirm that your company will use phishing-resistant multi-factor authentication and will separate its traffic.

How you separate depends on the use type. For **Internal use**, where only your team uses Claude, you split traffic with workspaces within 2 weeks. For **Customer use**, where people outside your business use your product or service, you split it with user profiles, and that must be done before you serve customers. Questions about scope, such as whether your current login method qualifies, belong with your Anthropic account team or Anthropic support before acceptance.